**I've got prompt caching on, and I keep only the last N screenshots and swap older ones for a placeholder. The two savings should just add up, shouldn't they?**

No, they work against each other. The README of Anthropic's computer-use-best-practices quickstart (in the claude-quickstarts repository) explains that prompt caching helps only when the prefix, the opening part of the request, is byte-identical from one call to the next.

The naive rule, "keep the last N images, replace older ones with a placeholder", breaks that condition as soon as you have more than N screenshots. On every turn a different image gets replaced, so the prefix differs on every turn and the cache misses on every turn. The quickstart's default `"interval"` pruning strategy exists to avoid this.